**Recalling a prompt from an earlier Claude Code session**

A prompt typed in an earlier session of the same project is still reachable in Claude Code by pressing the Up arrow, because typed prompts are kept in command history. Consecutive duplicates collapse there: if you send "run the tests" and immediately send "run the tests" again, only a single entry is recorded, so stepping upward moves on to the last prompt that was different.